**Q: I keep seeing values like `~~Jira` with two tildes in front. Am I right that these mark the spots the plugin customizer is meant to look for first?**

That's right. The MCP workflow of the cowork-plugin-customizer skill, part of the cowork-plugin-management plugin in Anthropic's anthropics/knowledge-work-plugins repository, tells Claude to begin by finding customization points, which are values prefixed with `~~`. The skill's own example is `~~Jira`. The second step tells Claude to check the findings of earlier phases of the customization and see whether it has already learned which tool the user uses. The answer to that check decides how Claude then searches for the connector.